The Inkbox connector in the Claude marketplace does not include voice. Its listing notes that it cannot place, answer or end calls, and that it generates no audio or synthetic speech. Calls are read-only in this connector: the assistant can review the history and text transcripts of calls that already took place.